A frontend developer has been refreshing his pull request for a quarter of an hour. The line for his team's risk rating still says "no result recorded yet", and he wonders whether it has hung.

That line belongs to a classifier in Claude Approvals, the public beta for Team and Enterprise plans in which rules decide who approves a pull request. A classifier answers a question about the change. Its line always starts with that text, and a run can take up to 10 minutes, or longer where the classifier's `def.yml` sets a longer time limit.

Refreshing won't help under an enforced rule, because the line stays as it is when the run ends. The answer shows the next time Approvals evaluates the pull request, for example when someone approves it or requests changes. The line then reads something like "`repo/change_risk`: reported `low` (advisory)".